**What the memory tool adds to compaction**

The memory tool gives a long-running agent on the Claude API a place for information that has to outlast a summary. Compaction, the server-side feature that summarizes older conversation context, holds the active context to a small size and needs no bookkeeping in the client. Developers of long-running agents should consider enabling both, because the jobs differ: compaction manages how much context is active, while files under `/memories` keep whatever must survive summarization.